After joining a media company's web team, Aisha wants to read the evaluations that were filed for the Playwright suite before she arrived. The `testdino-audit` skill in the TestDino plugin covers this as the last step of its preferred flow: browsing or retrieving previously submitted audits through the TestDino MCP server. With the current split tools, Claude calls `get_audit_report` with one of two actions:

```text
action: "list"
action: "get"
```

If the server exposes only the legacy `test_audit` tool, Claude uses that tool with the same `list` or `get` actions, so the action names are identical in both setups and only the tool name changes. The skill tells Claude to prefer `get_audit_report` when the split tools are available. In this flow, `submit_audit_report` plays no part in looking up old audits; it is the tool for submitting a completed report.